A translation agency runs long localization jobs through Claude Managed Agents and wants a small job card showing what each session has consumed so far. The developer's first version adds up token counts from individual model calls in a spreadsheet, and it has no line for running time or web searches.

The `session.usage` event already holds the running totals. It is a snapshot of the whole session, and it carries these items:

- the session's cumulative token totals
- `list_cost`, an `{amount, currency}` object rounded to the nearest cent
- `active_seconds`, the session's active running time
- `server_tool_use` counts
- an echo of the session's `budget`, present when a budget is set

Because the values are cumulative, the job card can display the most recent `session.usage` event as it stands. For budgeted jobs, the echoed `budget` lets the card show spend beside the cap.